An invoice for fast-speed Claude traffic may not equal token counts times the published fast mode rate. When that happens, check whether the requests used prompt caching and whether the data residency multiplier was in play. Each adjusts the rate after the fast mode price is taken as the starting point: prompt caching multipliers apply on top of fast mode prices, and so does the data residency multiplier. Cost estimates for `speed: "fast"` requests need to include them where they are relevant.